**Filling forms and reading pages inside Claude Desktop**

Opening and reading pages, clicking, typing, filling in forms, taking screenshots, and running JavaScript on a page are all actions Claude can take inside Claude Desktop on third-party (3P). They happen in the **Browser** pane of a task or Code session, where a user may also visit and sign in to any site. The pane appears once the built-in browser is turned on. Two cases are excluded from Claude's use of it: Code sessions in Windows Subsystem for Linux (WSL) and SSH remote sessions.